# How to update your company details through the regulatory-legal plugin

You can change a company-level value from the regulatory-legal plugin in Anthropic's claude-for-legal GitHub repository by using its customize skill. The skill offers guided edits to your regulatory practice profile, one item at a time, so you neither hand-edit YAML nor sit through the full cold-start interview (the plugin's initial setup) again.

**Step 1: confirm that setup is complete.** The skill directs Claude to begin by reading `~/.claude/plugins/config/claude-for-legal/regulatory-legal/CLAUDE.md` and, one level up, `~/.claude/plugins/config/claude-for-legal/company-profile.md`. If the first file does not exist or has `[PLACEHOLDER]` values left in it, Claude is to reply:

> You haven't run setup yet. Run `/regulatory-legal:cold-start-interview` first — customize is for adjusting a profile you already have.

**Step 2: run the command.**

```
/regulatory-legal:customize
```

**Step 3: describe the change and review it.** Claude is instructed to show you the existing value, ask for the replacement, explain what will change downstream and confirm with you before writing anything to the config.

**Step 4: note the wider effect.** Company name, industry, jurisdictions, practice setting and stage are not private to this plugin. They are shared across all 12 claude-for-legal plugins, and edits to them go into `company-profile.md`. The skill gives Claude this notice to deliver:

> This change affects all 12 plugins — any plugin that reads your jurisdiction footprint now sees [new value].

**Step 5: continue or stop.** Claude closes by saying that the next output will reflect the change and asking whether there is anything else.